A support lead at a software vendor asks a developer to recover a spreadsheet that a colleague uploaded to Claude and later removed. The developer's script can still see history entries about the upload, so he assumes the spreadsheet is stored somewhere he can reach.

Anthropic's Compliance API keeps the two things apart. Once a file is deleted, its content is gone, and requesting it returns a 404 `not_found_error`. The activity records about the file remain in the Activity Feed, the event history at `GET /v1/compliance/activities`, for the 6-year retention window.

The developer can therefore still look up events such as `claude_file_uploaded` or `claude_file_deleted`, but not download the spreadsheet. If the file went away together with its chat, there is no `claude_file_deleted` record, and he should look for the chat's `claude_chat_deleted` activity.